**How to keep Claude Tag away from PHI: steps for a Slack admin**

Claude Tag (beta) places Claude in Slack as a teammate that people @-mention. As of September 14, 2026, Anthropic stated that it was not yet covered by Anthropic's Business Associate Agreement (BAA), and the healthcare organizations using it kept it to channels and connectors that never touch protected health information (PHI). Admins decide where it works and what it can reach.

1. **Start from off.** Claude Tag can be off by default, so enable it only in channels you have approved.
2. **Disable DMs.** Direct messages to Claude Tag can be turned off.
3. **Scope connectors per channel.** Set the tools for each channel separately.
4. **Use an access bundle.** A bundle lets a team connect data sources such as its codebase and issue tracker in one channel while the EHR (electronic health record), clinical systems, and patient communications remain inaccessible.
5. **Know where PHI already lives.** Tennr, a patient orchestration platform, rolled out quickly because it allows PHI only in a limited set of private channels, so adding Claude Tag broadly introduced no new data problem. Per-channel scoping made approval easy.

Scoping also covers how freely Claude acts. Abe Griffiths, Tennr's VP of Business Operations and Strategy, wanted Claude in the offer tool channel to fix problems, modify code, skip PR reviews, and ship, a posture he called wrong for a Product or Eng channel.

On cost, Anthropic's September 14, 2026 article said Enterprise organizations that activated Claude Tag and linked it to GitHub received $25,000 in Claude Tag credit, and Team organizations with 10+ seats received $2,500. Those credits had an expiry date of October 1, 2026.